**Q: I'm new to no-code. My understanding is that if Bubble's AI builds something for me, I can still change it by hand in the visual editor. Is that right?**

A: Yes, that's right. The AI agent in Bubble, the no-code app development platform, is powered by Claude, and it builds in Bubble's visual development language, which users edit with point-and-click tools. Since the agent's work is expressed in that language, you can move between AI chat and visual editing as you go: ask the agent for a change, then adjust the result yourself. Bubble's Claude case study describes this back-and-forth as how users launch and scale their applications.